A procurement lead at a manufacturer is building an evaluation checklist for an AI system that will run several steps of a process without a person approving each one. He wants to know which qualities to ask about. Anthropic's The 2026 State of AI Agents Report argues that the shift toward automated workflows and multi-step agentic systems fundamentally changes what organizations require from AI. It names three requirements for models. They should be secure when handling proprietary data, compliant with industry regulations, and robust against adversarial attacks like jailbreaks. Those three items can become headings on his checklist: security with proprietary data, regulatory compliance, and resistance to adversarial attacks. They represent Anthropic's position as stated in the report's foreword.